To predict which sentences a replacement model can read after a refusal, look for a tool result. Take a turn with an introduction, a tool call with its result, and then two paragraphs of analysis before Claude refused. The introduction has a tool result after it, so the model that takes over sees it. The two paragraphs have none, so that model doesn't see them and starts them again past the `fallback` block. This position rule is part of Resumable Messages, a beta feature of the Claude API with the header `resumption-2026-10-08`.